Four teams at an investment firm have asked the chief operating officer for AI tools: the analysts, the quants, the staff who spend their days in spreadsheets and slides, and the developers who want to build an in-house application. Anthropic's May 5, 2026 article "Deploying Claude across financial services" describes how financial firms match Claude products to such work. Claude handles chat and research. Claude Cowork serves project-level work that spans files and apps. Claude Code is for quantitative and engineering teams. Claude for Microsoft 365 covers the hours spent in Excel, PowerPoint, Word, and Outlook. For building and deploying custom applications and agents, firms use the Claude Platform and Claude Managed Agents. Anthropic says most firms run more than one of these products.